**Mentor's memo: continuity in a customer-support assistant on the Claude API**

To the new engineer on the support assistant,

You asked which Claude Platform features matter for continuity between a customer's messages. We have evaluated two: Message Threads and the Memory tool.

Start with Message Threads, a Claude API feature used through the `thread` field. Do not picture a thread as permanent. Some events end a thread, and rules set how long one lasts, so our code needs a path for the customer who returns to a thread that is over. Replay is part of the mechanism too, so learn how it works before you change the conversation handler.

The `thread` field has rules of its own, and not every API feature can be combined with it. Whenever you add a feature to a threaded request, check it against the list of unsupported features. Availability and data retention are also defined specifically for Message Threads, and terms that you remember from another feature are no substitute.

Money and throughput come next. Adopting threads has an effect on price and on rate limits, so an estimate made for unthreaded traffic has to be redone. A thread also accepts `cache_control`, which is one more setting to review. Before you write thread handling by hand, look at the SDK helper for your language, because each language has its own.

The Memory tool is a separate thing. It operates through a set of commands over a directory structure, and Anthropic documents implementation patterns for it. If we adopt it, we begin from those patterns.

For your first week, please sketch what the assistant does when a thread ends, and list every feature that our requests would combine with `thread`.